**Worked example: matching a project to the Convex Backend plugin**

Suppose a developer is planning a multiplayer drawing game on Convex and wants Claude's help with the server side. Browsing the Claude marketplace, the developer finds Convex Backend, a plugin made by Convex, and compares the game's needs with what the plugin's listing says it helps Claude design.

| What the game needs | Area named in the listing |
|---|---|
| A structure for data about players, rooms and rounds | Schemas |
| Server-side logic that scores each guess | Server functions |
| Player sign-in | Auth |
| A place to keep finished drawings | File storage |
| A leaderboard reset that runs every night | Scheduled jobs |
| Several players sharing one canvas live | Real-time multiplayer features |

Every row has a match, and together the rows cover all six areas that the marketplace listing names. The platform fits too. The listing says that the plugin helps Claude design these features on Convex, and this game is being built there.

The developer can also check the game's broader goals against the stated purpose of the plugin. Its listing calls Convex Backend a skill for building backends that are reactive, type-safe and production-grade. Those three qualities are the listing's description of what Convex's skill is for, so they tell the developer what kind of backend the plugin is intended to help Claude produce.